**Must I drain the stream before asking for the result?**

*I believe a stream has to be looped to the end first, so my Rust code has an empty `while let` over `try_next()` just to reach the full Claude reply. Feels silly. Is it required?*

It isn't. In the Claude API Rust SDK, if you only need the complete message, you can skip the event loop and call `final_message()` directly on the accumulating stream, meaning one created with `accumulate()` before `.await`:

```rust
let mut stream = client.messages().create_stream(params).accumulate().await?;
let message = stream.final_message().await?;
println!("{} output tokens", message.usage.output_tokens);
```

Delete the empty loop. A loop over `stream.try_next().await?` is useful when you want to act on events as they arrive, for example to display text live.